**I'm a marketer, not a researcher. Is the august Digital Twins connector for Claude meant for people like me too?**

Yes. The august Digital Twins connector is built for product, marketing and research teams, specifically those who need user insight at the speed of their work. The digital twins are stand-ins for a company's users that august trains on the company's own data. Its listing in the Claude plugin marketplace names three uses: pressure-testing messaging, validating a positioning shift, and getting a read on a launch. august claims that teams can do these things "in minutes instead of weeks", and that time comparison is the listing's own claim.